Drug discovery, genetic data analysis, the study of complex biological systems and other life sciences uses of Claude are the applications that most interest Anthropic when it awards free API credits for research. Support is not confined to biology, though. Researchers in chemistry, physics, computer science, medicine/healthcare, earth sciences and environmental science are also covered, as are those in any other field with potential for significant scientific impact. All of them can apply to the AI for Science Program.